**`sandbox.filesystem.allowManagedReadPathsOnly`**

`sandbox.filesystem.allowManagedReadPathsOnly` is the Claude Code managed setting that locks the Bash sandboxing key `filesystem.allowRead` against developer changes. Developers can otherwise loosen sandboxing from `~/.claude/settings.json` or with the `--settings` flag. An administrator applies the lock by giving the key the value `true` in the organization's managed settings:

```json
{
  "sandbox": {
    "filesystem": { "allowManagedReadPathsOnly": true }
  }
}
```